# Code review: a Claude Code plugin manifest

The `plugin.json` under review belongs to a plugin that keeps its main commands in `commands/`:

```json
{
  "name": "deploy-tools",
  "commands": ["extras/"],
  "userConfig": {
    "api_endpoint": { "type": "string", "title": "API endpoint" }
  },
  "experimental": {
    "evals": "quality/evals",
    "monitors": [
      {
        "name": "deploy-status",
        "command": "\"${CLAUDE_PLUGIN_ROOT}\"/scripts/poll-deploy.sh ${user_config.api_endpoint}"
      }
    ]
  }
}
```

**`commands`, prefix.** The path `extras/` fails validation, since component paths are relative to the plugin root and must begin with `./`. The only exceptions are `"."` for `skills` and an `https://` bundle URL for `mcpServers`.

**`commands`, behavior.** Setting this key replaces the default, so `commands/` stops being scanned. Write `"commands": ["./commands/", "./extras/"]` to load both. The keys `agents`, `outputStyles`, `workflows`, `experimental.themes` and `experimental.monitors` also replace their defaults.

**`api_endpoint`.** A `userConfig` option, a value Claude Code prompts the user for, requires `type`, `title` and `description`. Add the missing `description`, the help text under the field. The `type` is fine, being one of `string`, `number`, `boolean`, `directory` and `file`. Avoid extra keys, because an unknown one fails validation.

**`experimental.evals`.** No change is needed. It names a directory below the plugin root with or without `./`, and it isn't a component path. The `claude plugin eval` command checks the value when it runs. If this becomes an array, only the first entry is used.

**The monitor.** An entry requires `name` (unique within the plugin), `command` and `description`, so add the short summary for the task panel and notification summaries. Remove `${user_config.api_endpoint}` too. The `command` runs through a shell as a persistent background process in the session working directory, and it can't reference `${user_config.*}`.